The assessment-only rule is the part of a Claude Fable 5 boundary prompt that separates a request for a change from every other kind of message. A boundary prompt is a set of explicit constraints on what the model should and should not do. The rule can be worded like this:

```text
When the user is describing a problem, asking a question, or thinking out loud rather than requesting a change, the deliverable is your assessment. Report your findings and stop. Don't apply a fix until they ask for one.
```